Working from her client's own codebase, a freelance engineer asks how Claude will find the example code it is supposed to build on. Step 1 of `/scaffold-commerce-agent`, a command in the commerce-builder Claude Code plugin, answers with a file check. Claude is told to treat the current repo as the reference, meaning the anthropics/commerce-agents code, when this file exists:

```
shopping-agent/core/shopping_agent/backend.py
```

Her client's repo has no such file, so the command tells Claude to use a local clone, or to clone `https://github.com/anthropics/commerce-agents.git` under `/tmp`. Claude is also told to note the tag or commit, which appears later in the plan that it plays back to her. The instruction on order is explicit: the listed reference files, such as the role's `backend.py` and `config.py`, are read before any code is written.